**`begin`...`rescue` in a Ruby MCP client**

`begin`...`rescue` is the Ruby construct recommended for wrapping tool calls in a Model Context Protocol (MCP) client. It is paired with two more error-handling practices: provide meaningful error messages, and handle connection issues gracefully. The chat loop of the Ruby client in the "Build an MCP client" tutorial uses the construct around query processing and prints the error's message:

```ruby
begin
  response = process_query(query)
  puts "\n#{response}"
rescue => e
  puts "\nError: #{e.message}"
end
```